A marketing team's brand rules, naming conventions, fiscal calendar, key performance indicators (KPIs), business type and monthly budgets can be stored once and used again, as can its targets for cost per lead (CPL), return on ad spend (ROAS) and cost per acquisition (CPA). A further category, "known context", is kept too. In the Supermetrics Ads & Marketing Analytics plugin for Claude, the skill that saves and reuses this information is `business-profile`.